**Q: What's the end-to-end sequence for the full RTMS bot in the Zoom plugin?**

The complete resilient bot in the Zoom plugin's RTMS (Real-Time Media Streams) example, from Anthropic's knowledge-work-plugins repository, runs five steps. It optionally triggers RTMS through the REST API and waits for the `meeting.rtms_started` webhook. Next it connects through `ResilientRTMSConnection`, the class that reconnects dropped sockets, then processes messages from the media WebSocket, and finally sets up graceful shutdown. With most logging removed, the core looks like this:

```javascript
await triggerRTMSStart(MEETING_ID);  // 1. optional
const rtmsInfo = await waitForRTMSWebhook(MEETING_UUID);  // 2

const rtms = new ResilientRTMSConnection(rtmsInfo, config);  // 3
await rtms.connect();

rtms.mediaWs.on('message', (data) => {  // 4
    const frame = parseMediaFrame(data);
    processMediaFrame(frame);
});

process.on('SIGINT', () => {  // 5
    rtms.cleanup();
    process.exit(0);
});
```